After adding customer labels to its Claude calls, a meeting-notes company sees every request succeed and marks the ticket as done. All of its traffic leaves through a corporate proxy.

Success alone doesn't show that the labels arrived. The label is a user profile ID, sent in the `anthropic-user-profile-id` header so that Anthropic can attribute a request to one end customer. The Claude API response doesn't repeat the ID, and a request without one is just left unattributed. An overlooked code path can omit the ID, and a proxy or gateway can drop the header.

Logging the ID with each request lets the team count end-customer requests that went out without it. Those logs record what was sent, not what arrived, so they would miss a header removed by the proxy. Testing each path with a malformed ID, which should return a `400`, checks the receiving side.